The authors of "The path to an AI-native SDLC" (Anthropic, December 17, 2026) say that moving more changes toward fewer human approvals should be the stated goal. They call it a common misconception that this means the enterprise takes on more risk. In their account, reviewers focus on the changes that carry the most risk, and review is lightened on lower-risk changes as data supports it. Stronger safeguards come first: guardrails to monitor changes, and AI such as code review to reduce the burden on reviewers, before approvals are reduced.